**Container expiration in programmatic tool calling**

Code execution containers, which run Claude's scripts in programmatic tool calling on the Claude API (code execution version `code_execution_20260120` or later), expire 30 days after creation. After about 5 minutes of inactivity, a container is checkpointed. Sending a request with its ID inside the 30-day window restores it. The `expires_at` timestamp returned in the response's `container` field is a shorter rolling value, and it doesn't report the 30-day limit.